Which client path should a Claude Message Batch take in Java? The answer depends on whether the batch, a bundle of Messages API requests run asynchronously, needs a beta feature. Without one, the Claude Java SDK's standard `client.messages().batches()` serves. With one, the code uses `client.beta().messages().batches()` instead and builds its params with the classes from the matching beta package.

```java
// No beta feature
client.messages().batches().create(standardParams);

// Beta feature needed
client.beta().messages().batches().create(betaParams);
```